**Redacting a memory version with AWS credentials**

An AWS access key ID, secret access key and session token, together with a region and a workspace ID, are the inputs for redacting a memory version (one recorded change to a memory) with the curl command below. SigV4 signing uses the string `aws:amz:$AWS_REGION:aws-external-anthropic`, while the workspace ID travels as a header.

```bash
curl https://aws-external-anthropic.$AWS_REGION.api.aws/v1/memory_stores/$MEMORY_STORE_ID/memory_versions/$MEMORY_VERSION_ID/redact \
    -X POST \
    -H 'anthropic-version: 2026-10-21' \
    -H 'anthropic-beta: agent-memory-2026-07-22' \
    --aws-sigv4 "aws:amz:$AWS_REGION:aws-external-anthropic" \
    --user "$AWS_ACCESS_KEY_ID:$AWS_SECRET_ACCESS_KEY" \
    -H "x-amz-security-token: $AWS_SESSION_TOKEN" \
    -H "anthropic-workspace-id: $ANTHROPIC_AWS_WORKSPACE_ID"
```

This is the Claude Platform on AWS form of the beta endpoint Redact a Memory Version.